A one-time password (OTP) sign-in is needed before Claude can carry out a Domino's transaction or reach a user's personal data, since all tools of those two kinds require an OTP-authenticated session. Two lighter tasks are treated differently: viewing the menu and looking up a store might succeed with no sign-in at all. This is the authentication rule stated in the Claude marketplace listing for the Domino's India plugin, which works only in India.